**Q: So a data cube in ASM declares its axes in one object and keeps the numbers in a separate one?**

Yes. In the Allotrope Simple Model (ASM) overview from the instrument-data-to-allotrope skill of Anthropic's bio-research plugin, a data cube is the pattern for multi-dimensional array data. Its `cube-structure` object declares `dimensions` and `measures`, and each entry has an `@componentDatatype`, such as "double", and a `concept`, such as "elapsed time" or "absorbance". The `data` object then holds matching `dimensions` and `measures` arrays of values.

```json
{
  "cube-structure": {
    "dimensions": [{"@componentDatatype": "double", "concept": "elapsed time"}],
    "measures": [{"@componentDatatype": "double", "concept": "absorbance"}]
  },
  "data": {
    "dimensions": [[0, 1, 2, 3, 4]],
    "measures": [[0.1, 0.2, 0.3, 0.4, 0.5]]
  }
}
```